# Rollout Note for Owners: Enabling Claude Motion in an Organization

**Audience:** Owners and Primary Owners on Claude Team and Enterprise plans.

**Feature:** Claude Motion, which builds short animations from a member's content. It is in beta on these two plans.

## Where the control lives

Owners and Primary Owners switch Claude Motion on or off for the organization in **Organization settings > Artifacts**, at claude.ai/admin-settings/artifacts.

## What differs by plan

| | Team | Enterprise |
|---|---|---|
| Default state | On | Off until an owner turns it on |
| Owner can turn it on or off | Yes | Yes |

A Team owner who takes no action leaves the feature available to members. An Enterprise owner who takes no action leaves it unavailable.

Enterprise plans have one further control: with custom roles, owners can restrict Claude Motion to particular groups. For example, an owner might open it to the communications and sales groups only.

## What to tell members

**Usage.** Claude Motion counts toward the plan's usage limits in the same way as other work with Claude. Members should expect an animation that is long or complex to consume more of their limit than an ordinary message would.

**Visibility.** Turning the feature on does not make anyone's animations visible to colleagues. Each one starts out private to its creator. A member who wants others to see an animation opens it and clicks "Share."